A greeting-card shop's assistant has a function for order status, and web search is switched on as well. Reading transcripts, the developer finds many turns with no tool activity: a request for a birthday verse, a question about what a haiku is, a customer's "thanks, that's lovely." She wonders whether the tools are wired up properly.

They are. On the Claude API, the default `tool_choice` is `{"type": "auto"}`, which leaves the decision to Claude on each turn. In that mode Claude responds directly for creative tasks (the verse), stable knowledge (the haiku question) and conversational turns (the thanks). A tool call comes when a request maps to a tool's described capability and the answer isn't already in context, as with "Where is my order?"

Web search is a server tool, run on Anthropic's infrastructure, and each server tool also has its own trigger boundary for when Claude calls it.